To see every matter at once, along with which one is currently in use, a practitioner running Anthropic's privacy-legal plugin (from the claude-for-legal repository on GitHub) can print a table whose columns are Slug, Client, Matter type, Status, Opened and Active. An asterisk (`*`) flags the active matter, and closed matters stored in `_archived/*` are grouped beneath their own "Archived" heading when there are any. Status comes from the front-matter or opening lines of each file matching `matters/*/matter.md`. The command that produces this overview is:

```
/privacy-legal:matter-workspace list
```